**What tool renews the server certificate on a Claude Platform MCP tunnel? I inherited the deployment and only see an `mcp-proxy` image.**

Look inside that image. The setup component of MCP tunnels (research preview) is a binary named `setup` shipped in `mcp-proxy`, and it provides `renew-cert`.

Its main role comes with programmatic access, the mode that provisions credentials automatically. There it authenticates over Workload Identity Federation, fetches the tunnel token, generates a CA and server certificate, and registers the CA with Anthropic.

The name varies by deployment. In Helm it is the setup Job, a pre-install hook. In Compose it is the `setup` service, a Compose profile. If your predecessor chose manual provisioning, no setup component runs, and the CA and certificate were generated outside it.